**Holding on to output that wasn't sent**

New output from a running test suite shouldn't be thrown away just because your code chose not to pass it to Claude this time, and that choice shouldn't trigger an API call either. Retain the output and make no request. This is how an async tool loop on the Claude Messages API treats a skipped progress update, an interim `"running"` result for a slow tool call that the loop leaves out of `messages`.